An engineer at a hotel chain builds one Claude assistant for front desk staff, accountants and maintenance crews. Every request loads every packaged workflow that the company has, and the assistant sometimes overlooks the one that a receptionist needs.

The packaged workflows are Agent Skills, and the fix on Claude Platform is role-based bundles: Skills grouped by organizational role so that each user's active set stays focused. Each Skill's name and description competes for attention in the system prompt, so too many active Skills can lead to a wrong pick or a missed one. API requests also accept at most 20 Skills each.

The engineer should define one bundle for each role and include only the Skills relevant to that role's daily workflows. A receptionist's requests then carry the front desk Skills and leave out the accounting and maintenance ones.